At a regional newspaper, a platform engineer called Amara has written one-off glue code to connect Claude to the article archive. A colleague suggested an open standard for such connections, and she wants to learn both the server side and the client side.

That standard is the Model Context Protocol (MCP), and the Claude Academy course "Building with the Claude API" has a section named after it. The "Model Context Protocol" section starts with Introducing MCP, MCP clients and Project setup. It continues with Defining tools with MCP, The server inspector and Implementing a client. It finishes with Defining resources, Accessing resources, Defining prompts and Prompts in the client.

Amara can open the course at academy.claude.com and follow that sequence, which covers tools, resources and prompts as well as the client implementation. The quiz on Model Context Protocol comes at the end.